Monday mornings bring a surge to a commuter app that rewrites transit alerts in plain language, and some riders get nothing while Claude is busy. The team wants the screen to stay useful.

The app uses Claude for Foundation Models, a beta Swift package that offers Claude inside Apple's Foundation Models framework on the OS 27 betas. It surfaces both rate limit errors (HTTP 429) and overloaded errors (HTTP 529) as `LanguageModelError.rateLimited`, so one case covers both. A common pattern is to catch it and do one of three things: answer that turn with `SystemLanguageModel`, Apple's on-device model; queue the request; or show a retry option.

Rewriting a short alert suits the first choice, since the on-device model is sized for lightweight tasks. Both models use the same `LanguageModelSession` API, so falling back means swapping the `model:` argument.